A CTO has budget for one improvement this quarter. Her engineers' coding agents are opening pull requests faster than anyone can read them, and she is choosing between running more agents and building better checks. The Datadog team, drawing on its work with Claude Code and its Temper system, advises assuming that verification, not generation, is the real bottleneck.

Its reasoning is that agents already produce code faster than any team can review, and the gap between what is generated and what is proven is where failure modes pile up. The team's instruction is direct: "Invest there, not in more throughput."

Datadog's own investment in that gap is Temper, a kernel that puts each agent-written specification through four independent layers of analysis before loading it. On that advice, the CTO's money goes to the checks.